**Every Monday I ask Claude to summarize my inbox. Can it just do that by itself, even if my PC is off?**

Ask Claude to run it as a scheduled task, meaning a task that repeats on a schedule you describe. A Monday morning inbox summary fits, and so does a request like "Every weekday at 8 AM, summarize new messages in my team's Slack channels." Scheduled tasks can run in the cloud, so they keep going when your computer is off. Work that depends on files or apps on your computer is different, since that needs Claude Desktop open. Scheduling is part of the new Claude experience, in which Claude Cowork's abilities are available from any conversation.